"SDK Logs & Troubleshooting" is a reference file in the general skill of the Zoom plugin, which lives at `partner-built/zoom-plugin` in Anthropic's knowledge-work-plugins GitHub repository. It covers collecting Zoom SDK logs, which help diagnose issues during development and back up escalations to Zoom support. The file tells readers to always consult Zoom's official log retrieval guides for the most up-to-date instructions: https://developers.zoom.us/blog/vsdk-log-retrieval-instructions/ for the Video SDK and https://developers.zoom.us/blog/msdk-log-retrieval-instructions/ for the Meeting SDK. If those URLs are unavailable, it suggests searching for "zoom sdk log retrieval".